**Our report generator asks Claude for huge responses in one blocking Java call. Is that the recommended shape for long jobs?**

No. For longer-running requests in the Anthropic Java SDK, Anthropic's recommendation is to consider streaming. The risky combination is a non-streaming call with a large `maxTokens` value, the setting that caps the length of the output. While that call waits, the connection can sit idle, and some networks drop idle connections after a certain period. When that happens, the request fails or times out, and your code never receives a response from Anthropic. The SDK does ping the Claude API periodically to keep the connection alive, but the pings only reduce the impact of such networks. If the report needs a large `maxTokens`, send it as a streaming request.